**Worked example: reading the demo's requirements.txt against its architecture**

The archived repository anthropics/riv2025-long-horizon-coding-agent-demo, built for AWS re:Invent 2025, runs its coding agent in a Python 3.12 harness (the system around the agent). Five lines of its `requirements.txt` map onto the harness's main jobs:

```
claude-agent-sdk>=0.1.6      # Core: runs Claude agent sessions
boto3>=1.28.0                # AWS SDK (CloudWatch, SSM, Secrets Manager)
PyGithub>=2.8.1              # GitHub issue/PR management
opentelemetry-api>=1.20.0    # OTEL trace propagation
aws-opentelemetry-distro     # AWS ADOT for CloudWatch delivery
```

*Line 1.* `claude-agent-sdk` runs the agent sessions. Together with `bedrock-agentcore` it handles orchestration on AWS Bedrock AgentCore (Graviton, ARM64), and the model is `us.anthropic.claude-opus-4-6-v1` via Amazon Bedrock. Every SDK tool call passes through pre- and post-tool hooks in `src/security.py`, the enforcement layer, which includes `bash_security_hook` and `universal_path_security_hook`. Constants for the model, ports and security allowlists sit in `src/config.py`.

*Line 2.* `boto3` reaches three AWS services. Secrets Manager stores secrets, SSM Parameter Store coordinates state, and CloudWatch is the third. The `src/` modules include `cloudwatch_metrics.py`, which publishes heartbeat metrics, and `token_tracker.py`, which tracks token usage and cost limits.

*Line 3.* `PyGithub` manages GitHub issues and pull requests.

*Lines 4 and 5.* These supply trace propagation and delivery to CloudWatch, matching the observability stack of AWS Distro for OpenTelemetry (ADOT) and CloudWatch Logs.

The rest of the harness stack consists of AWS CDK in TypeScript with CloudFormation, Amazon ECR for container images, S3 with CloudFront for frontend hosting, five GitHub Actions workflows for CI/CD, and Playwright for end-to-end tests.